**I expected a p-value behind `significant` in hillclimb's paired results. What actually sets that flag?**

The type has no p-value field; the flag comes from a confidence interval. A `PairedDelta` is the per-case comparison of a variant against a reference in hillclimb's `state.json` (schema v2), and it has five fields:

```ts
{ mean: number, ci_lo: number, ci_hi: number, n: number, significant: boolean }
```

`ci_lo` and `ci_hi` bound a Wald CI computed over the per-case deltas, and `significant` is true when that interval excludes zero. An interval from 0.04 to 0.19 gives `true`, and so does one from -0.30 to -0.05, because the flag says nothing about direction. One running from -0.02 to 0.11 contains zero and gives `false`.